Step two of a craft brewery's label pipeline lays out the text, and it must not start until step one, a bulk job of label copy from Claude, is finished. So far the developer has run step two by hand the next morning and hoped for the best.

The bulk job is a Message Batch, and the Claude Ruby SDK can report its state. `client.messages.batches.retrieve(batch.id)` returns the batch with a `processing_status`. One line makes the script block, asking again every 60 seconds until the work is over:

```ruby
sleep 60 until client.messages.batches.retrieve(batch.id).processing_status == :ended
```

The status is a Symbol, so the comparison must use `:ended`; the String `"ended"` never matches and the loop would go on forever. A batch can take up to 24 hours, so the wait may be long and `batch.id` should be stored. Layout then reads from `results_streaming`.